List chats, the Compliance API endpoint that pages through Claude Enterprise chat metadata, sorts ascending by the `order_by` field, oldest first. The default field is `created_at`, and ties are broken by `id`. Responses carry the pagination fields `first_id`, `last_id`, and `has_more`. Passing a response's `last_id` as `after_id` on the next request walks toward newer chats. For incremental exports, the final page's `last_id` is persisted and supplied as `after_id` on the following run.